An internal dashboard that shows each Claude Enterprise group's name, origin, attached roles and last update can draw on a single Admin API endpoint. Every `rbac_group` object supplies `id`, `name`, `source_type`, `role_ids`, `created_at` and `updated_at`. The objects arrive in a `data` array next to `has_more` and `next_page`. Groups managed by an identity provider through SCIM are not filtered out; they are listed beside the ones the enterprise created directly. The endpoint is `GET /v1/organizations/rbac_groups`, and the group-reading scope for the Enterprise Admin API key is `read:rbac_groups`.